Each verification need for the Access Transparency transparency log (beta) maps to one read-only call. For the newest signed statement of the log's state, fetch `GET /checkpoint`; the public keys that check its signatures come from `GET /keys`. Proving that one event is present uses `GET /inclusion`, while proving growth from a checkpoint you saved to the latest uses `GET /consistency`. Merkle hash tiles come from `GET /tile/{level}/{index}`, and bundles of leaf bytes from `GET /tile/entries/{index}`. All six paths sit below `https://api.anthropic.com/v1/compliance/transparency_log/`.